**How do I give a single agent web search and fetch and nothing else? I want a fair baseline against my orchestrator team.**

Disable the toolset by default, then switch on only the two web tools. The Claude Cookbook notebook "Orchestrator pattern: big models for planning, small models for execution" (published July 2, 2026) builds its solo control this way with the Managed Agents beta API in Python. The solo agent runs on the same frontier model as the orchestrator and gets the same two tools as the workers:

```python
solo = client.beta.agents.create(
    name="solo-researcher",
    model=ORCHESTRATOR_MODEL,
    tools=[{
        "type": "agent_toolset_20260401",
        "default_config": {"enabled": False},
        "configs": [
            {"name": "web_search", "enabled": True},
            {"name": "web_fetch", "enabled": True},
        ],
    }],
    system=SOLO_PROMPT,
    betas=BETAS,
)
```

Here `ORCHESTRATOR_MODEL` is the frontier model ID, `SOLO_PROMPT` is your system prompt and `BETAS` holds the beta flags. Every other tool in `agent_toolset_20260401`, such as bash, stays off.